**Q: I picked Sonnet 5 in Cowork because I heard it has a million tokens, but my conversation got compacted about halfway there. What happened, and which other models have 1M?**

That is expected. In Claude Cowork on paid plans (Pro, Max, Ultra, Team, Enterprise), Claude Sonnet 5 has a 1M token context window, but it automatically compacts the conversation at 500K tokens.

Eight other models have a 1M token context window in Claude Cowork: Claude Fable 5.2, Claude Fable 5.1, Claude Fable 5, Claude Opus 5.5, Claude Opus 5, Claude Opus 4.8, Claude Opus 4.7 and Claude Sonnet 5.5. The version number matters here, because Claude Sonnet 5.5 and Claude Sonnet 5 are separate models and the compaction at 500K tokens is a Sonnet 5 behavior.